# Where `fromEnv()` Looks: Backend Configuration in Java

A *backend* in the Anthropic Java SDK is a platform-specific `Backend` implementation that lets the client work with Claude on a particular cloud platform. Six such classes exist: `VertexBackend`, `BedrockMantleBackend`, `BedrockBackend`, `FoundryBackend`, and two in beta, `AwsBackend` and `GoogleCloudBackend`. All six offer the same two entry points, `fromEnv()` and `builder()`, and whichever you call, the finished backend goes to `.backend()` on `AnthropicOkHttpClient.builder()`:

```java
AnthropicClient client = AnthropicOkHttpClient.builder()
    .backend(AwsBackend.fromEnv())
    .build();
```

The method name is shared, but the inputs are not. Three backends show how they differ.

**Claude Platform on AWS (beta).** `AwsBackend`, shipped in `com.anthropic:anthropic-java-aws`, reads `ANTHROPIC_AWS_WORKSPACE_ID`. Its region and credentials come from the AWS default region/credential chain.

**Claude Models on Google Cloud (Google managed).** `VertexBackend`, shipped in `com.anthropic:anthropic-java-vertex`, reads `CLOUD_ML_REGION` and `ANTHROPIC_VERTEX_PROJECT_ID`, and it authenticates with Application Default Credentials.

**Claude Models on Google Cloud (Anthropic managed, beta).** `GoogleCloudBackend`, shipped in `com.anthropic:anthropic-java-google-cloud`, reads `ANTHROPIC_GOOGLE_CLOUD_WORKSPACE_ID` and `ANTHROPIC_GOOGLE_CLOUD_PROJECT`, together with Google Application Default Credentials. It is a different offering from the Google managed one, which stays with `VertexBackend`.

Two patterns make the list easier to remember. First, both beta backends read a workspace ID variable. Second, the two Google backends share a credential mechanism, Application Default Credentials, yet name the project differently: `ANTHROPIC_VERTEX_PROJECT_ID` belongs to the Google managed offering and `ANTHROPIC_GOOGLE_CLOUD_PROJECT` to the Anthropic managed one.